**Deciding which virtual desktop pools get Cowork**

To decide which Windows virtual desktop users receive Cowork (Claude Desktop's agentic workspace) and Advanced file analysis in Chat, a Claude for Government administrator picks one desktop per pool and runs the Cowork readiness check, which verifies most virtualization requirements. Only where it passes should the two features be made available. Both features need a virtual machine managed by Claude Desktop, and a desktop that is itself a virtual machine can start one only if its hosting platform exposes nested virtualization.